**Q: Box is listed in my `.mcp.json`. Will the legal-clinic setup report it as connected?**

Only if a test call succeeds. The `cold-start-interview` skill in Anthropic's `legal-clinic` plugin (anthropics/claude-for-legal) separates two states: a connector listed in `.mcp.json` is *available*, while one that is actually responding is *connected*. Claude is told to report one of three marks for each connector:

- ✓ only after a successful response to a simple MCP tool call, such as a list or search.
- ⚪ "configured but not verified" when it has no way to test, with a one-line how-to for confirming.
- ✗ when the integration is not found, with the manual fallback and how to connect.

The skill says never to report ✓ based on configuration alone.